# Questions and answers: who can see Claude Desktop on third-party (3P) data on a device

**Can a colleague with a separate login on the same computer open my files?**
Not from a standard OS account. The application-data directory, where Claude Desktop on third-party (3P) keeps its data, is owner-only on macOS and Linux and follows the user profile's permissions on Windows. Administrators of the machine can read it.

**Does the app encrypt any credentials?**
Some of them. API keys saved from the in-app configuration window and OAuth tokens for managed MCP servers are examples of credentials that the app encrypts with the operating system's secure storage.

**Can titles or paths appear outside the app window?**
Yes. The app adds entries to places such as the macOS Dock menu, Spotlight, the Windows taskbar jump list, and folder menus. Those entries can show folder paths and the titles of Code sessions and tasks.

**Should we remove those entries?**
Setting `disableDeepLinkRegistration` to `true` removes them, with a side effect: `claude://` links no longer open the app. Sign-in to a plugin server outside **Code** depends on those links, so check whether your users need that sign-in before changing the setting.

**With Claude Desktop's telemetry off, can a crash still send anything to Microsoft?**
It can. When the app crashes or stops responding, Windows Error Reporting can create its own dump of the app's memory, which may include a credential or conversation text. Windows can upload that dump if the device sends optional diagnostic data, regardless of the app's telemetry settings.